The `role: "system"` message is where an application's own notices go on Claude Sonnet 5.5 and Claude Haiku 5.5 in a Claude Messages API tool loop. A notice is text written by the application, such as a reminder. It is placed after the `user` message holding the tool results and the user's relayed words. A notice and the user's words must never share a block.

```json
[
  {
    "role": "user",
    "content": [
      { "type": "tool_result", "tool_use_id": "toolu_01", "content": "12 passed, 0 failed" },
      { "type": "text", "text": "Also update the changelog before you finish." }
    ]
  },
  { "role": "system", "content": "The remaining token budget is now 20,000 tokens." }
]
```